`gh-mock` is a bash script included in `managed_agents/example_data/orchestrate`, the example data for the Claude Managed Agents cookbook `CMA_orchestrate_issue_to_pr.py` in the anthropics/claude-cookbooks repository. It fakes the `gh` subcommands that are relevant to the mock maintainer workflow, in which an agent drives an issue to a merged pull request. The script's state persists in the `.gh-state/` directory.